**Q: I'm new to this and a bit unsure about the file side. If I add Nutrient DWS to Claude Desktop, where does it look for my documents, and where do the finished ones end up?**

You choose where it looks. The Nutrient DWS extension for Claude Desktop reads its input files from a sandbox directory, which is a folder that the user selects. A document you want signed, redacted or otherwise processed should therefore be in that folder. When the work is done, the extension writes the processed results back to local output paths, so both the input and the output are local files. This fits how Nutrient DWS is packaged, as a local extension running as a stdio MCP server.